Showback and chargeback reporting need Claude costs attributed to teams or departments, but claude.ai reports Claude Tag spend by Slack channel. The way to bridge the two is channel design. When every channel belongs to a single team or department and has its own scope, the per-channel breakdown on the Claude Tag usage page reads as a report by team. A spend limit placed on such a channel then works as that team's budget.